# How to give a fallback model its own settings

With server-side fallback on the Claude API (beta, header `server-side-fallback-2026-07-01`), a refused request is retried on a model from the `fallbacks` list. Each item in that list, called an entry, can hold settings for its own attempt.

**Step 1: Use only the supported fields.** They are `model`, `max_tokens`, `output_config`, `speed` and `thinking`.

```json
{
  "fallbacks": [
    { "model": "<permitted fallback model>", "max_tokens": 2048 }
  ]
}
```

A field that belongs only on the request returns this 400 error, and the fix is to delete the field from the entry:

```text
fallbacks.{index}: '{field}' is not a supported field. Supported: model, max_tokens, output_config, speed, thinking.
```

**Step 2: Put effort or thinking on the entry if the answer ignored it.** When the fallback model doesn't support a value, it uses its own default and raises no error, so the mismatch shows up only in the answer. Setting the field on the entry is the fix.

**Step 3: Keep `between_tools` off the entry.** An entry whose own `thinking` has the type `between_tools` is rejected with a 400. Either set that type on the request's top-level `thinking` or pick another type for the entry.

**Step 4: Read the reason if an override fails.** The request with the entry's settings applied has to be valid for the fallback model. Otherwise the response is:

```text
the effective fallback request for '{entry}' is invalid with `fallbacks[].{field}` overridden: {reason}
```

Adjust the named field on the entry according to `{reason}`.